**Q: I found simple-chatapp in the claude-agent-sdk-demos repo. Can I just deploy it as my company's chat product?**

Not as it stands. The Simple Chat App (`simple-chatapp` in the `anthropics/claude-agent-sdk-demos` repository) is a demo chat application that uses the Claude Agent SDK, with a React frontend and an Express backend. It is an example app meant for demonstration purposes, and it is not production-ready.

Use it to see how a browser chat interface and a Node server can be put together around the Agent SDK. Before real users rely on something like it, you would need to consider isolating the SDK in its own container or service, storing chats in a database, syncing conversation transcripts, and adding user authentication and authorization.